A Claude API message that pointed to an uploaded file successfully yesterday can fail today if the file's lifetime has run out in between. Messages referring to expired Files API files do not succeed. A Java developer diagnosing such a failure can look at the value that was given to `expiresInSeconds` when the file was uploaded through `client.files()` (Anthropic Java SDK 2.56.0 or later, no beta header), since it determines when the file expires.